Copying a teammate's Python error handling into Java, a developer on a hotel concierge assistant finds that the class names don't carry over. He needs to catch the cases where a hotel's Claude organization can't be charged.

Claude Platform OAuth linked billing (beta) returns such refusals as `402` or `403`, and the Anthropic SDKs name the classes by language:

| SDK | `402` | `403` |
| --- | --- | --- |
| Python, TypeScript | `PaymentRequiredError` | `PermissionDeniedError` |
| Ruby | `Anthropic::Errors::PaymentRequiredError` | `Anthropic::Errors::PermissionDeniedError` |
| Java, PHP | `PaymentRequiredException` | `PermissionDeniedException` |
| C# | `AnthropicPaymentRequiredException` | `AnthropicForbiddenException` |
| Go | `*anthropic.Error` | `*anthropic.Error` |

Outside Go, each class covers every error with its status, so he still reads the error code, with `errorCode()` in Java, to find the cause. Go uses a single type for every status, which means checking its `StatusCode`.